**Q: If we roll back mid-conversation from Claude Sonnet 5.6 to Claude Sonnet 5.5, I assume the reasoning goes along, since it's the same family?**

It doesn't. Claude Opus 5.6 is the only other model that inherits reasoning from Claude Sonnet 5.6. Move the conversation to Claude Sonnet 5.5 or any other model, and the Claude API drops the Claude Sonnet 5.6 thinking blocks, the blocks that hold its reasoning, without billing you for them. The reasoning isn't gone for good, though. Keep sending the full history, and if the conversation later returns to Claude Sonnet 5.6, the model reads its own thinking blocks again.